**Which Claude product fits which stage of product work**

This guide is drawn from the workflow of Jess Yan, product manager for Claude Managed Agents, Anthropic's APIs for cloud-hosted agents. The choices below are hers, and they mostly turn on how clear the job to be done has become.

**If the problem is still murky,** Yan uses Claude and Claude Cowork. She relies on them for open-ended research and discovery, the early-stage exploration in which she wants an ongoing conversation.

**If the job is clearer,** she switches to Claude Code and uses it to write and ship a custom agent built on Managed Agents. Her demo building agent is one such bespoke agent. It has access to demo GitHub repos, branding assets and an event deck, and from prebuilt templates it produces a polished demo tailored to its audience, for instance a conference or a customer meeting.

**If the open question is whether an API design holds up,** she builds against it. An elegant spec on paper, she argues, can fall apart on the first attempt to build with it. Claude Code lets her sketch an agent against pre-production versions of the Managed Agents API specs, and within an afternoon she can be running a real end-to-end prototype.

**If a developer is new to Managed Agents,** one way in is the latest version of Claude Code with its built-in `claude-api` skill. The developer gets started by prompting Claude as follows:

```
start onboarding for managed agents in Claude API
```